`retrieve()` and `update()` under `client.beta.organization.ip_allowlist` in the Anthropic Python SDK pair up to read and then replace an IP allowlist through the Claude Admin API (beta). The first call returns the ranges and their version, and the second submits the full list with that version:

```python
import anthropic

client = anthropic.Anthropic()

allowlist = client.beta.organization.ip_allowlist.retrieve()

client.beta.organization.ip_allowlist.update(
    ip_ranges=["198.51.100.0/24", "203.0.113.0/24", "2001:db8::/48"],
    ip_ranges_version=allowlist.ip_ranges_version,
)
```

`ip_ranges` has to hold every range worth keeping, because omitted ranges are removed.